Step-down and step-right are the two basic moves of the model × effort cost walk, which searches Claude model tiers and effort levels for the cheapest cell that clears an eval's quality floor. Step-down follows a pass: the passing cell is recorded as the incumbent, its cost is labeled c*, and the walk moves to the next lower tier. Step-right follows a fail: the walk stays on the same tier and raises effort. As soon as there is an incumbent, neither move may enter a cell unless it is projected under c*.